Traces of Messages API requests can be had on any of the three AWS offerings for Claude, on every model, through OpenTelemetry tracing, which follows a vendor-neutral standard that most observability platforms support. Traces of Managed Agents sessions are listed for only one of them. That one is Claude Platform on AWS; neither Amazon Bedrock nor Amazon Bedrock (bedrock-runtime) names Managed Agents among its traced APIs.